At or under 256 KiB is where an MCP server SHOULD hold the body of each webhook event delivery. Anything bigger may be turned away, either by the receiver itself or by an intermediary in front of it. Retrying is then not allowed: the server MUST count the rejection as a non-retryable failure for that one event. SEP-3415, the Events extension proposal for the Model Context Protocol (created 2026-10-05, status Final), names the rejection status as `413 Payload Too Large`.